Floor plans reach a property-listing tool in two ways. Agents drop new drawings into a folder on the office computer, and older plans already appear on the agency's website. The Python developer wants Claude to describe both kinds.

Where the image lives decides the source type in the Claude API. A local file uses a base64 source: the script reads the bytes, encodes them, and supplies `type`, `media_type` and `data`. An image at a web address uses a URL source, which passes only the address and skips reading and encoding.

```python
import base64

with open("image.png", "rb") as f:
    image_data = base64.standard_b64encode(f.read()).decode("utf-8")
local = {"type": "base64", "media_type": "image/png", "data": image_data}

hosted = {"type": "url", "url": "https://example.com/image.png"}

response = client.messages.create(
    model="claude-opus-5-6",
    max_tokens=16000,
    messages=[{"role": "user", "content": [
        {"type": "image", "source": hosted},  # or local
        {"type": "text", "text": "Describe this image"}]}],
)
```